Polling faster hasn't helped. A security engineer at a chip design firm reads Claude records every few seconds, hoping to stop prompts that contain pasted access tokens, but each record arrives after the model has already handled the prompt.

The Compliance API retrieves records after the fact, so no polling interval lets it block anything. Inference hooks are the Claude Platform feature that acts inline. The organization's AI security server receives each governed prompt before inference and can deny it in real time, which is where the token check belongs.

The Compliance API still has a role in his design. It returns richer data, such as organization settings and full non-text files, which helps when he reviews an incident later. Stopping a prompt calls for inference hooks, and looking back in detail calls for the Compliance API.